Three tools cover working with n8n nodes from Claude. When suggestions are wanted, `get_suggested_nodes` gets suggested nodes; when the question concerns types, `get_node_types` gets node types; and for searching nodes there is `search_nodes`. This trio is included in the n8n plugin for Claude, which lets users talk to their n8n instance directly and is listed at claude.com/marketplace/plugins/n8n.